Hannah supports teaching staff at a university and holds administrator access in Canvas LMS. While filling in the key that links Canvas to Claude for Education, she finds that the Placements area already has some options selected, and she has to decide whether to keep them.

For the Claude LTI, the LTI 1.3 integration between Claude for Education and Canvas, Anthropic recommends removing the defaults under **Placements** and adding two options: "Course Navigation" and "Assignment Edit." This is a recommendation for the Claude LTI Developer Key, which is created under Admin -> Developer Keys. Following it, Hannah clears the default entries, adds those two, and then clicks "Save." The Placements step comes just after toggling Privacy Level to Public under Additional Settings.